Speaking differently to a user in Uruguay than to one in Colombia is the example that BrainLogic CTO Nicolás Loeff gave when he said Claude understands each region's particularities. Such localization was crucial to his company's product. By the account in Anthropic's case study, other large language models could manage general conversation yet fell short of Claude's nuanced grasp of the cultures, dialects and commerce norms of Latin America. The product that needed this was Zapia, BrainLogic's messaging-based AI assistant.